**A task in my Claude Code agent team looks stuck, and the tasks that depend on it never start. What's going on?**

You may be seeing task status lag, a known limitation of the experimental agent teams feature. Teammates, the sessions that work on tasks assigned by the lead session, sometimes fail to mark a task as completed. Any task that depends on it then stays blocked. Check first whether the work is actually done, since the status may simply be behind. Then either update the task status manually or tell the lead to nudge the teammate that owns the task.